A healthcare company has sold a division, and its regulatory counsel no longer wants updates from one agency cluttering his digest. He asks to remove it entirely.

The customize skill of the regulatory-legal plugin, in Anthropic's claude-for-legal repository, carries the guardrail "Never delete a section." When a user wants to "drop" a regulator, the skill tells Claude to offer marking it `[Monitor only]` instead, and to explain what that does: monitoring keeps the regulator's feed in the archive but pulls it out of the active digest.

For the counsel, the practical result is a digest without that agency, while its feed remains archived. He gets the offer by running `/regulatory-legal:customize` and describing the regulator he wants to drop.